Administrators deploying Claude Code have three authentication and provider controls that only organization-deployed managed settings can hold. For a self-hosted runner host that restricts login but should allow `--nested-model-access`, the key is `allowNestedModelAccessUnderForceLogin`. To name the Enterprise Admin Console organizations a machine will accept settings from, use `allowedAdminConsoleOrgUUIDs`. To confine a machine to certain API providers, set `allowedProviders`.